**A mode Team organizations don't get**

Turning on the new unified Claude experience gives a Team organization one conversation that covers both chat and Cowork on web, desktop, and mobile, but one mode is left out. Owners planning how members will use the experience should account for this current limitation, which applies to Team plans as a whole: they do not include Efficient mode.